A developer on a code-review bot has shell scripts that post request bodies to create a cloud environment and a memory store. She wants to move them into versioned files without learning a new format.

For `ant apply` (`ant` CLI 1.30.0 or later), a resource file contains the same request body she would send to that kind's create endpoint on the Claude API. An environment goes in a YAML file in `environments/`, such as `environments/cloud.yaml`:

```yaml
name: review-env
description: Cloud container with limited networking for review sessions.
config:
  type: cloud
  networking:
    type: limited
    allow_package_managers: true
```

A memory store goes in a YAML file in `memory_stores/`, such as `memory_stores/review-notes.yaml`:

```yaml
name: Review notes
description: Recurring issues the reviewer has recorded between runs.
```

Running `ant apply .` from the repository root creates both after she approves the plan.